**Tracking where an MCP request stands**

Following a request through its execution means knowing which piece of work it is, what state it is in, how often to check on it, and how long its results last once it finishes. The experimental design in the Model Context Protocol's `2025-11-25` specification answers those four questions with `taskId`, `status`, `pollFrequency` and `keepAlive` respectively. Both time values are in milliseconds, and the polling interval is a suggestion. Together the fields are metadata of the task primitive, introduced by SEP-1686 (created 2025-10-20), which now stands as a historical record.